Old budget notes at a film-script analysis company mention $7.50 and $37.50 for bulk jobs, and a new developer cannot tell which models those figures belong to or whether to plan around them.

They are the listed Message Batches API prices, per MTok (million tokens), for Claude Opus 4.1 and Claude Opus 4: $7.50 for batch input and $37.50 for batch output. The Message Batches API processes requests asynchronously at 50 percent of standard prices.

Both models are retired, with exceptions. Claude Opus 4.1 is retired except on Claude Models on Google Cloud (Google managed) and Bedrock. For Claude Opus 4, the only exception is Claude Models on Google Cloud (Google managed). All active models support batches, so the developer can budget new script jobs on Claude Opus 5.6, at $2 input and $10 output.